An application upgraded from 0.x to 1.x of the `anthropic` Python SDK may raise no error while its monitoring quietly loses the SDK's requests. The cause is tracing or application performance monitoring (APM) instrumentation that works by patching `httpx`; version 1.x uses the fork `httpx2` for HTTP, so the patch no longer observes SDK traffic. To learn whether a project is exposed, look for Sentry's `HttpxIntegration`, for `HTTPXClientInstrumentor`, and for the module path `opentelemetry.instrumentation.httpx`.